Gideon, a plugin tinkerer, has two add-ons that each paint behind the Claude Code desktop chat. After previewing a scene from one, the window goes bare, and later a clear command removes the other add-on's picture.

One of the two is Anthropic's Theme examples plugin, and both effects are among its known limits. With another backdrop mod installed, meaning another plugin that draws behind the chat, a `/fireworks` show or a theme preview ends on a bare window. It stays bare until that other mod sets its backdrop again.

The second effect follows from a session having one theme at a time. On newer versions of Claude Code, clearing a theme, as with `/custom-theme off`, clears whichever one stands, including another plugin's. Gideon should check which plugin's theme is showing before he clears it.